The game-master agent in a text adventure built on Claude keeps forgetting which doors players have unlocked. Its developer rewrites the prompt to push the agent to record such events in memory, and the eval score goes up. The column counting memory writes, however, reads the same as last round.

That mismatch matters in the `/claude-api hillclimb` loop. The edit was meant to work through more frequent writes, so the engagement rate (how often the mechanism fires) should have moved along with the score. When the score shifts and engagement stays put, the likely explanations are noise or a harness artifact, meaning a quirk of the code that runs the eval. She works out which of the two it is before making her next edit, so that later changes are not stacked on a gain that may not exist.